**Q: Does the QuickDesign skill handle the odd cases, like a competitor brand missing from search, using it from the claude.ai website, or pushing creatives to Meta?**

All three have their own documents in the QuickDesign CLI skill's `references/` folder. When `spy brands --search` returns 0 results from Spy Brands, QuickDesign's competitor ad library, `spybrands-add-on-miss.md` has Claude confirm, resolve the brand's Facebook page and then run `spy add`. For people on claude.ai in the browser, `connecting-claude-ai-via-mcp.md` explains how to connect via MCP and what is available that way versus CLI-only. Publishing is covered by `deploy-meta.md`, which describes the `meta` commands. These publish designs as PAUSED Meta ads and also provide insights, report and radar analytics on your own Meta ad performance.